A translator's glossary assistant fires a tiny background call every few minutes during long breaks and ignores whatever comes back. Some afternoons cost more than expected, and the logs hold no record of failures.

Those calls are prompt cache keep-alive requests: `max_tokens: 0` re-sends of the unchanged prefix. Anthropic's tests with 45-minute pauses lost them in two ways. On Claude Fable 5.1, sessions that sent each request a single time lost some to rate-limit refusals. On Claude Fable 5.2, the losses were timeouts, from a test client that gave up after 30 seconds and never retried.

The Claude Fable 5.1 keep-alive mean that Anthropic reported, $0.71 USD per 5-issue session, comes from six sessions that resent any refused request within two seconds. The glossary assistant should check each keep-alive result, resend refused requests promptly, and log timeouts.